**Thinking on Haiku, Fable and Mythos models**

Thinking lets Claude work through a problem before it answers, and Claude Platform supports it beyond the Opus and Sonnet families. Nine more model identifiers qualify:

- Haiku: `claude-haiku-5-5`, `claude-haiku-4-5-20251001`
- Fable: `claude-fable-5-2`, `claude-fable-5-1`, `claude-fable-5`
- Mythos: `claude-mythos-5-2`, `claude-mythos-5-1`, `claude-mythos-5`, `claude-mythos-preview`

That is two Haiku models, three Fable models and four Mythos models.